**Task budgets are a different feature from session budgets**

Task budgets belong to the Messages API. They are advisory and counted in tokens, and the model uses them to regulate itself within one agentic loop. A session budget, by contrast, is a Claude Managed Agents (beta) feature: a hard cap in US dollars, written in cents, that the platform enforces on a single session. The Messages API does not offer session budgets, and task budgets are what to use there instead.